Section 6.5.1, "Rescue Medicine," is part of FDA-Clinical-Protocol-Template.md, the NIH/FDA clinical trial protocol template bundled with the clinical-trial-protocol skill in Anthropic's anthropics/healthcare GitHub repository. It sits under 6.5 Concomitant Therapy. Its instructions ask the protocol author to list all medications, treatments and/or procedures that may be provided during the study for "rescue therapy," together with relevant instructions about administering rescue medications. When rescue therapy has no place in the trial, the author keeps the heading and notes it as not-applicable.